A batch action, in Claude's computer use toolset (`computer_toolset_20260801`), is a short sequence of desktop actions returned together in one response and run in order by the application. Models that support the toolset, such as `claude-opus-5-6`, typically put a `screenshot` call last, which lets Claude observe what the earlier actions did before choosing its next move. This ending is typical, not guaranteed. A closing call looks like this:

```json
{
  "type": "tool_use",
  "id": "toolu_01Xf5W1sD8Q9aBcJ7kLmN2pQ",
  "name": "screenshot",
  "toolset_name": "computer",
  "input": {}
}
```